Dele, a backend developer at an architecture practice, writes his own form upload to update the practice's Claude Plugin. He names the file field `files`, and the server behaves as though he attached nothing.

The field name is the cause. Create Plugin Version in the Claude Plugins API (`POST /v1/organizations/plugins/{plugin_id}/versions`, Claude Enterprise organizations only) takes a `multipart/form-data` body, the same upload used to create a Plugin. Each file part must be named `files[]`, with the brackets; a part named plain `files` is not read. The body's other field is the optional `release_notes`.

```bash
curl https://api.anthropic.com/v1/organizations/plugins/$PLUGIN_ID/versions \
    -H 'Content-Type: multipart/form-data' \
    -H 'anthropic-version: 2026-10-21' \
    -H "Authorization: Bearer $ANTHROPIC_API_KEY" \
    -F 'files[]=@/path/to/file' \
    -F 'release_notes=Updates the drawing checklist.'
```

If Dele already has code that creates a Plugin, its form-building logic carries over unchanged.